Raising the DAU/MAU ratio (daily over monthly active users) from 0.35 to 0.50, lifting D30 retention (users returning after 30 days) for new users from 40% to 55%, and having 3 core workflows above an 80% task completion rate are illustrative Key Results, not reported product data. They either state a starting value and a target or name a completion rate to reach. All three sit under the example objective "Make our product indispensable for daily workflows", which the metrics-review skill in Anthropic's product-management plugin uses to show how an OKR (Objectives and Key Results) is written.